Claude Code Action has a structured outputs feature that returns validated JSON results. Those results automatically become GitHub Action outputs. The README of anthropics/claude-code-action describes the feature as intended for complex automations. It sits alongside the action's other capabilities on GitHub pull requests and issues, such as code review, code implementation and progress tracking.